Adding or editing several Zoom Phone users in bulk relies on two batch operations that differ by HTTP method. Updating the properties of multiple users is a `PUT`, operation ID `updateUsersPropertiesInBatch`, while batch adding users is a `POST`, operation ID `batchAddUsers`. Both go to `/phone/users/batch`. For listing phone users, the Zoom Phone API uses `GET /phone/users`, which the Zoom plugin in anthropics/knowledge-work-plugins names `listPhoneUsers`.